**Seeing `Not logged in` or `Invalid API key`**

Messages like `Invalid API key` and `Not logged in` from a Claude Agent SDK agent are authentication errors. A key stored only in a `.env` file won't be picked up, since neither the Python nor the TypeScript SDK loads such files on its own; you can load it yourself, for example with the `dotenv` package, before calling the SDK. Confirm that the shell launching the agent has the environment variable `ANTHROPIC_API_KEY` set.

```bash
export ANTHROPIC_API_KEY=your-api-key
```